**Can I just grab `.message.content` from every entry right after creating a Message Batch with Anthropic's Python SDK?**

Two checks come first. Results become accessible once the batch has been processed, which the batch signals with `.processing_status == 'ended'`. After that, pass the batch ID to `client.messages.batches.results()` and loop over what it returns, testing each entry's result type before touching the message:

```python
import anthropic

client = anthropic.Anthropic()
batch_id = "batch_abc123"

result_stream = client.messages.batches.results(batch_id)
for entry in result_stream:
    if entry.result.type == "succeeded":
        print(entry.result.message.content)
```

Note the path as well: the content is at `entry.result.message.content`, one level deeper than you wrote. So wait for the `ended` status, then read Claude's reply from the entries whose `entry.result.type` equals `"succeeded"`.